In a Claude Messages API Thread, a response accepts a single continuation. A client that reuses an older response's `id` in `previous_message_id`, after some request has already continued from it, gets status 400. The right value for that field is the `id` of the latest response in the Thread. The API labels the mistake `thread_already_continued` in `error.details.error_code`.